Hana builds an internal dashboard for a research lab and wants it to show details of the lab's bucket right after someone brings it into service with the Claude API. She needs to know what the reply contains. The beta method Activate External Storage (`POST /v1/organizations/external_storage/{external_storage_id}/activate`) returns a `BetaExternalStorage` object, which describes a storage bucket in the organization's own cloud account.

The example 200 response has nine top-level fields: `id`, `created_at`, `display_name`, `provider_config`, `setup_template_version`, `status`, `type`, `updated_at` and `user_profile_id`. In it, `type` is `"external_storage"`, `id` is `"estrg_01SDCCSbTxrXDpWc1phhtcfK"` and `setup_template_version` is the string `"2"`. Hana can take the label for her dashboard from `display_name` and the timestamps from `created_at` and `updated_at`.